**Desktop version of `claude --agent`?**

Start a new local session in the Claude Desktop Code tab, type `@` in the prompt box, and select a user-level subagent. The whole session then runs with that subagent's system prompt and tool restrictions, which is the Desktop equivalent of the Claude Code CLI's `--agent` flag.

Two conditions apply: the session has to be a new local one, and the subagent you choose has to be a user-level one. The model comes from the model picker in the row under the prompt box, so the session runs on whichever model you selected there.